**Once `page.goto()` returns on my dynamic app, I can start inspecting the DOM straight away, can't I?**

No. Inspecting too early is the common pitfall named by the webapp-testing skill in Anthropic's anthropics/skills repository. On a dynamic app, the Playwright script should wait for the `networkidle` load state before any inspection, so that the JavaScript has executed. The skill's example places the wait directly after navigation and marks it as critical:

```python
page.goto('http://localhost:5173') # Server already running and ready
page.wait_for_load_state('networkidle') # CRITICAL: Wait for JS to execute
```

Screenshots, DOM inspection and selector discovery come after that wait in the skill's reconnaissance-then-action pattern.